**The git status example for Claude Code's status line**

The git status example is a Claude Code status line script that shows the branch plus colored counts of changed files. It tests for a repository with `git rev-parse --git-dir` and reads the branch with `git branch --show-current`. Line counts of `git diff --cached --numstat` give staged files, shown as green `+N`, and those of `git diff --numstat` give modified files, shown as yellow `~N`. Outside a git repository, only the model name and directory are printed.

```bash
if git rev-parse --git-dir > /dev/null 2>&1; then
    BRANCH=$(git branch --show-current 2>/dev/null)
    STAGED=$(git diff --cached --numstat 2>/dev/null | wc -l | tr -d ' ')
    MODIFIED=$(git diff --numstat 2>/dev/null | wc -l | tr -d ' ')
fi
```